**Removing an environment, session, vault or memory store**

Two separate removal calls exist for an environment in Claude Managed Agents (beta): one deletes it and one archives it. Sessions, vaults and memory stores offer the same pair. All four can also be created, retrieved, updated and listed. In Python and TypeScript the methods are `create`, `retrieve`, `update`, `list`, `delete` and `archive` on `client.beta.environments`, `client.beta.sessions`, `client.beta.vaults` and `client.beta.memory_stores`. Go spells them `New`, `Get`, `Update`, `List`, `Delete` and `Archive` on `Environments`, `Sessions`, `Vaults` and `MemoryStores`.